**Where common review-handling mistakes are listed**

Mistakes such as arguing with a reviewer in public, paraphrasing customer quotes or promising an unauthorized discount are collected in one place in Anthropic's Small Business plugin. Every mistake gets a short "Why it matters" rationale, followed by a contrast between a bad way and a good way of handling the situation. That list belongs to the plugin's review-reputation skill and lives at `small-business/skills/review-reputation/reference/gotchas.md` in the anthropics/knowledge-work-plugins repository on GitHub.